Input and output types on Claude Haiku 4.5 are not symmetrical. The model takes in text as well as images, yet everything it returns is text. On the synchronous Messages API, that text can run to 64K tokens. Developers who want such details inside a program can turn to the Models API, which lets code query the limits and capabilities of Claude Haiku 4.5.